**Q: Where do cell type labels go for scANVI, and what do I put for cells nobody has annotated?**

Labels belong in `adata.obs`, for example in a column called `cell_type`, and unlabeled cells are marked `"Unknown"`. That is the convention in the scRNA-seq integration reference of the scvi-tools skill in Anthropic's bio-research plugin, where scANVI is the semi-supervised model that uses cell type labels. Its example checks the label counts and then copies the labels into a new column for partially labeled data:

```python
print(adata.obs["cell_type"].value_counts())

adata.obs["cell_type_scanvi"] = adata.obs["cell_type"].copy()
# adata.obs.loc[unlabeled_mask, "cell_type_scanvi"] = "Unknown"
```

The commented line shows how the cells selected by `unlabeled_mask` would be set to `"Unknown"`.